**The macOS client secret helper script for Box in Claude Desktop**

On macOS, the Box client secret helper script is a shell script that prints the Box OAuth client secret for Claude Desktop on third-party inference. Save it at a path such as `/opt/corp/bin/box-mcp-secret` and mark it executable:

```bash
#!/bin/sh
printf '{"clientSecret":"%s"}' "YOUR_BOX_CLIENT_SECRET"
```

Anyone who can read the file can read a secret written into it. Where devices have a secret store or vault CLI, have the script fetch the secret from there instead.